# Code review: Salesforce entries in a Claude Desktop managed configuration

An admin who manages Claude Desktop through MDM submitted two entries to connect it to a production Salesforce org. A bootstrap server response takes the same entries.

The first belongs in `allowedPluginMarketplaces` and adds the marketplace that holds the Salesforce plugin. It passes review unchanged:

```json
{
  "source": "github",
  "repo": "salesforce/salesforce-skills",
  "ref": "claude-prod-ga"
}
```

The second, for `managedMcpServers`, points at Salesforce's hosted MCP server:

```json
{
  "name": "salesforce-prod",
  "transport": "http",
  "url": "https://api.salesforce.com/platform/mcp/v1/platform/headless",
  "oauth": {
    "clientId": "YOUR_CONSUMER_KEY",
    "authorizationServer": ["https://login.salesforce.com", "https://yourorg.my.salesforce.com"],
    "callbackHost": "localhost"
  }
}
```

**Problem 1: the name.** `salesforce-prod` has to become `salesforce`. The plugin defines its own MCP server called `salesforce`, and Claude Desktop pairs the admin's entry with that server by name, then connects it using the entry's client ID. Users who lack the entry receive the plugin's skills and none of its Salesforce tools.

**Problem 2: two authorization servers.** Although `authorizationServer` is written as an array, it must hold exactly one URL. Keep `https://login.salesforce.com` for the shared Salesforce login page, or keep only the My Domain URL to send users to the org's own login page.

The corrected entry, using the shared login page:

```json
{
  "name": "salesforce",
  "transport": "http",
  "url": "https://api.salesforce.com/platform/mcp/v1/platform/headless",
  "oauth": {
    "clientId": "YOUR_CONSUMER_KEY",
    "authorizationServer": ["https://login.salesforce.com"],
    "callbackHost": "localhost"
  }
}
```

Before deploying, replace `YOUR_CONSUMER_KEY` with the Consumer Key of the agent registered for Claude Desktop in Salesforce's Headless Toolkit App.